**Nine subsections on adverse events**

Nine subsections, numbered 8.3.1 through 8.3.9, must all appear with complete regulatory definitions when Claude drafts the adverse event portion of a clinical trial protocol, and the instructions mark this as critical. The whole portion runs to roughly 300 lines. It is Section 8.3, Adverse Events and Serious Adverse Events, and the requirement is set by the Step 4 subskill of the clinical-trial-protocol skill, found in the healthcare plugin of Anthropic's GitHub repository anthropics/healthcare.